Ferry passengers will rebook crossings through an agent next month, and refunds need a staff member's approval. The TypeScript developer is choosing between writing the tool-handling code by hand and using the SDK's helper. In Claude Managed Agents, that helper is the session tool runner, available in Python, TypeScript and Go, which executes custom tool calls for your application.

For a client that real users depend on, the runner fits only when no call needs approval. The refund tool uses `always_ask`, so the developer starts from the reference custom tool loop, provided for Python and TypeScript. It runs an approved tool only after the server echoes the `allow` on the stream. The same choice applies with the `auto` policy, with calls longer than the runner's 325 seconds, and in other languages. A session that starts workflow runs needs a loop that follows runs instead.